**After a refused Claude Tag Bundle update in a restricted organization, do I need to reconcile whatever half of it went through?**

There is no half to reconcile. When an organization with restricted changes sends the Claude Tag API a request that both adds and removes, the request is refused whole. Say a Bundle holds plugins A and B, and you send a replacement list of B and C. That request removes A and adds C, so on refusal A stays and C isn't added. If the removal is what you need, send a request that only removes, which some restricted organizations are allowed to make. You might be unable to add A back later. The API is in beta for Claude Enterprise organizations only.